**Attaching to a backgrounded session with nothing to resume**

Suppose you send a Claude Code session to the background using `/background` or the `←` key, and it stops before it has run any turn of its own. If Claude Code also can't locate the conversation the session came from, attaching to it fails because there is no content to resume. The refusal reassures you that an originating conversation, if there was one, remains intact. It opens with the words `This session has no saved transcript`.